`commonroom_query_analytics` is the Common Room tool for rep actions, and the roi-attribution skill sets out basics for every call to it. The `filters` need either `personaIds` or `memberIds`. To cover the whole workspace, Claude calls `list_objects` with objectType `Persona` and uses every id whose `parentId` is null. A time window spans at most one year and is passed as `start` and `end` with the user's UTC offset, together with `timeZone`. The skill's example timestamp is:

```
2026-09-01T00:00:00-04:00
```